**Q: I assume the cold-start interview in Law Student only asks which classes I'm taking. Correct?**

Classes are just one item. The Claude marketplace listing for the Law Student plugin describes `cold-start-interview` as both an about-you interview and a materials intake. On the personal side, it covers classes, bar jurisdiction and learning style, where the choice is drill-me versus explain-to-me. On the materials side, it covers past outlines, graded essays, old exams, MBE (Multistate Bar Examination) sets, syllabi and papers.